**Decision guide: does the Shipt plugin fit a grocery task in Claude?**

A person deciding whether to add the Shipt plugin from the Claude marketplace can compare the task at hand with the claims on Shipt's listing.

*Is the task about groceries from nearby stores?* Shipt's tagline in the marketplace reads "Groceries and more, delivered same-day from your favorite local stores." An order from a local store for same-day delivery matches that description.

*Is the store still undecided?* Finding available grocery retailers is the first thing that the listing says Shipt helps with through Claude.

*Does the person want to look at items before choosing?* Product browsing is also among the stated capabilities.

*Will the order change along the way?* The listing says that users can get help both building a private cart and editing it.

*Where does checkout take place?* In the listing's words, Shipt helps users "continue checkout in the Shipt shopping experience", so the checkout step carries on in Shipt's own shopping experience.

*Which tools come with the plugin?* Two are named, Browse and Shop, and they are the only entries in the listing's Tools list.

When those answers suit the task, the next step is to open claude.com/marketplace/plugins/shipt and select "Add to Claude". The button opens in a new tab.